A technical lead at a nonprofit plans a volunteer sign-up tool that opens inside Zoom. Before assigning the work, he wants a checklist of what must exist on day one.

The zoom-apps-sdk skill in the Zoom plugin of Anthropic's knowledge-work-plugins repository lists six prerequisites for building a Zoom App. The app must be configured as the "Zoom App" type in the Zoom Marketplace. It needs OAuth credentials, a Client ID and Secret, with Zoom Apps scopes. It needs a web application, for which Node.js with Express is recommended. The app's domain must be on the Marketplace domain allowlist; without that, Zoom shows a blank panel with no error message. Local development calls for ngrok or an HTTPS tunnel. Finally, the backend server needs Node.js 18+.